**I've always written long, step-by-step prompts for Claude. What's the difference between a plugin and a skill, and do I still need those prompts with the Small Business plugin?**

A plugin is a bundle: it packages a set of skills together with the connectors those skills read from. A skill is one item in that bundle, a set of instructions for a specific task. Because the instructions ship with the plugin, Claude already knows the steps for a range of tasks once the Small Business plugin is installed. For those tasks you can drop the long prompts, since a few words are enough. "Close the month" can stand in for a paragraph describing how to close your books.